**Deleting a runner's starting secret along with its Job**

An on-demand self-hosted Claude Code runner in Kubernetes needs its starting secret as a file, and that copy should disappear with the runner's Job. In a self-hosted Agent Proxy setup (public beta), the order is Job first, Secret second, with ownership already declared when the Secret is created. Produce the manifest with `kubectl create secret generic`, `--from-file=environment-secret=<file>` and `--dry-run=client -o json`, name the Job as its owner, and send the result to `kubectl -n claude-runners create -f -`. Your `spawn-runner` hook, which launches the runners, performs these steps, and the field that records the owner is `ownerReferences`.